Fewer tool calls run on incomplete input when streamed replies that were damaged in transit are detected more reliably. Separately, sessions on third-party providers, or with telemetry or feature flags switched off, let Claude know after compaction which MCP tools it had loaded so that it can load them again. Both improvements shipped in version 2.1.337 of Claude Code, Anthropic's agentic coding tool.